**Output schema errors in the Rust MCP client**

`Tool ... declares an output schema but returned no structured content` and `Structured content from tool ... does not match its output schema` are errors from the Rust client in the Model Context Protocol (MCP) "Build an MCP client" tutorial. Both mean the same underlying thing: the result the MCP server returned does not satisfy the `outputSchema` that the server itself declared for the tool.